`"default_config": { "enabled": true }` in an `agent_toolset_20260401` entry keeps the built-in tools of Claude Managed Agents on by default (beta `managed-agents-2026-04-01`). It is the starting point for a restricted agent: the `configs` array then names only the tools to disable. This entry of the agent's `tools` array removes three of them:

```json
{
  "type": "agent_toolset_20260401",
  "default_config": { "enabled": true },
  "configs": [
    { "name": "bash", "enabled": false },
    { "name": "web_fetch", "enabled": false },
    { "name": "web_search", "enabled": false }
  ]
}
```